**Keeping a self-hosted-only beta away from the hosted service**

Requests bound for the hosted Claude service must not carry the beta that file requests need on a self-hosted Claude Managed Agents server, because the hosted side will refuse it. Send it to your own server and nowhere else. SDK users attach it to individual calls instead of configuring it a single time on the client object. The beta in question, which belongs to the preview Files API for self-hosted servers, is `self-hosted-files-2026-12-09`.